**Will we get Safety Case files for messages sent before storage setup?**

*Our Claude Platform workspace has been live for months, and we're only now adding the bucket for Sealed Safety Data. I expected older traffic to be covered too.*

Older traffic isn't covered by file delivery. On Claude Platform, the Enterprise Frontier Safeguards beta gives you Safety Case files only for messages sent after the workspace starts using its safety data bucket. That's the bucket selected under **Sealed Safety Data storage**, which holds data your team can't read.

For example, if the workspace begins using the bucket on a Wednesday, a message sent that Monday won't result in a Safety Case file. A message sent on Thursday can, if automated safety monitoring finds a potential violation in it.